**How `setup-zoom-websockets` is triggered**

The `setup-zoom-websockets` skill in the Zoom plugin for Claude describes itself as background reference for persistent Zoom event streams. It instructs Claude to prefer workflow routing first and to turn to the file only when WebSockets are plausibly better than webhooks. Its front matter declares five trigger phrases:

```yaml
triggers:
  - "zoom websockets"
  - "websocket event subscription"
  - "persistent zoom events"
  - "low latency zoom events"
  - "zoom websocket connection"
```